The traditional fix-and-review cycle, the round of fixes and re-reviews that follows feedback on code, gets shorter when a fix can be applied with a single click. Anthropic's customer case study describes a system that works this way: once it has identified an issue, it automatically generates a fix suggestion for the developer. The system is Graphite's AI code reviewer, which runs on Claude.